To read a list of memory stores from a Terraform configuration, you can use the Anthropic Terraform provider, published as `anthropics/anthropic` and currently in public beta. Seven fields describe each store it returns: `id`, `name`, `description`, `metadata`, `created_at`, `updated_at` and `archived_at`. Those objects are collected in a read-only list called `items`, and the data source that produces the list is `anthropic_beta_memory_stores`.

```hcl
data "anthropic_beta_memory_stores" "listed" {}

output "store_names" {
  value = data.anthropic_beta_memory_stores.listed.items[*].name
}
```